**Watching particular resources for changes in MCP**

A client that cares about one resource, such as `file:///project/src/main.rs`, can have a Model Context Protocol (MCP) server tell it each time that resource changes. The server reports every such change as a `notifications/resources/updated` message on a stream that the client opened. To get that stream in specification version 2026-07-28, the client lists the resource URIs in `notifications.resourceSubscriptions` and sends them in a `subscriptions/listen` request. A server signals support for these resource-specific updates through the optional `subscribe` feature of its `resources` capability.